One entry in Anthropic's sample list of Claude organization rate limits has no label, no model names and no per-minute limiters. It carries a lone limit of 500000, an example value, under the type `enqueued_batch_requests`. That is the entry whose `group.type` is `batch` in the Rate Limits API, and a parser has to cope with its missing `display_name` and its `null` value for `models`.

```json
"group": { "type": "batch", "id": "rlg_01Wn3pBz6kCg9vHtQ7mLxD5a" },
"models": null,
"limits": [{ "type": "enqueued_batch_requests", "value": 500000 }]
```